To list Claude Tag Bundles from a Terraform configuration, use the Anthropic Terraform provider, a public beta release that manages an Anthropic organization and Claude Managed Agents resources as code. Running `terraform init` installs it for any configuration that contains this line:

```hcl
source = "anthropics/anthropic"
```

The Bundles come back in a read-only Attributes List called `items`, and the data source that returns that list is named `anthropic_beta_claude_tag_bundles`.